**Request headers of List Compliance Roles**

The List Compliance Roles endpoint of the Claude Compliance API, `GET /v1/compliance/organizations/{org_uuid}/roles`, lists two request headers. The first is `anthropic-version`, a string that is not marked optional; the example request sets it to `2026-10-21`. The second is `x-api-key`, also a string, which is optional. The example request omits `x-api-key` and sends an `Authorization: Bearer` header with the Compliance API key.